**Giving an AI assistant email abilities over MCP**

An AI assistant that needs to send an email, test one, or work with email templates can get all three abilities from a single Model Context Protocol (MCP) server. Sending goes through a delivery API, testing uses a sandbox environment, and template management covers four operations: create, update, delete and list. The delivery API and the sandbox both belong to Mailtrap, and the server is listed in the Claude marketplace as the Mailtrap plugin.